**Question:** New to Agent Skills. Do I have to build every Skill from scratch, or did Anthropic ship some ready-made ones?

**Answer:** The first release, in beta on October 16, 2025, offered both kinds. Skills are folders of instructions, scripts, and resources that Claude loads dynamically for specialized tasks.

- **Anthropic-managed Skills** were prebuilt for working with PowerPoint (.pptx), Excel (.xlsx), Word (.docx), and PDF files.
- **Custom Skills** were your own, uploaded through the Skills API (`/v1/skills` endpoints) to package domain expertise and organizational workflows.

A slide deck task, for example, matched the prebuilt PowerPoint Skill, while your company's release checklist fit a custom Skill. Whichever kind you chose, Skills required the code execution tool to be enabled.